Suppose a connected platform sends back a portfolio's exposure divided into buckets. Claude is meant to repeat each row exactly as returned and not to add the rows up into a new total it produced itself. The same holds for any single figure: the platform's number goes in, without recalculation by Claude. This guidance comes from the "Reading platform analytics" rules in the Claude for Financial Advisors plugin, which Anthropic publishes for use with Claude Cowork.